Some quizzes produced by a Python e-learning tool are missing their answer keys, and no exception shows up in the logs. The tool runs its own loop over `client.messages.stream(...)`, and its `create_quiz` definition sets `"eager_input_streaming": True` so that teachers can watch questions appear.

That flag changes who checks the input. With eager input streaming on, the Claude API server no longer validates the tool input. The Anthropic Python SDK's parser is tolerant, and for malformed JSON it can return a silently truncated object. Only JSON it cannot parse at all raises `ValueError`, so the absence of an error proves nothing about completeness.

The application has to validate the parsed input before running the tool, for instance by confirming that every required field of its `input_schema` is present with the right type. It should also check `stop_reason == "max_tokens"`, which signals a truncated input.